**Why the digest keeps arriving every Friday**

When a status digest from Claude shows up in a team's channel Friday after Friday with no new request, a standing schedule is behind it. The posts continue until a person in the channel either alters that schedule's instructions or puts it on pause. This is how a routine behaves in Claude Tag, the product that adds Claude to a channel as @Claude. Friday is only an example, since the team picks the day at setup.